A second question that appeared in Claude Code during certain sign-ins was added in version 2.1.353 and taken away in version 2.1.354. With it gone, the user once more finishes signing in from the browser. The change applies to MCP sign-ins that Claude itself starts.